**Adding a menu command for summaries**

A newsroom developer, Ingrid, wants reporters to pick a "summarize" command and supply an article and an optional word limit. In the Model Context Protocol (MCP) this is a prompt, a parameterized message template. The TypeScript SDK's `server.registerPrompt` takes a name, an object with `title`, `description` and `argsSchema`, and a handler that returns `messages`:

```typescript
server.registerPrompt(
  "summarize",
  {
    title: "Summarize document",
    description: "Generate a concise summary of the given text",
    argsSchema: { text: z.string(), max_words: z.string().optional() },
  },
  ({ text, max_words }) => ({
    messages: [{
      role: "user",
      content: { type: "text", text: `Summarize in ${max_words ?? "100"} words:\n\n${text}` },
    }],
  }),
);
```

In Python's fastmcp, a function decorated with `@mcp.prompt` returns the message string:

```python
@mcp.prompt
def summarize(text: str, max_words: str = "100") -> str:
    """Generate a concise summary of the given text."""
    return f"Summarize in {max_words} words:\n\n{text}"
```

Anthropic's `build-mcp-server` skill gives both as examples.